**Q: So I'm the person on our team who always ends up chasing legal holds, and I lose track of who's covered and when a refresh is due. What does the litigation-legal plugin's matter intake actually record about a hold?**

It records seven fields. The `/matter-intake` skill in Anthropic's claude-for-legal repository writes a `legal_hold` block into each matter's row in `_log.yaml`, the plugin's matter log. The block holds `issued`, `issued_date`, `scope`, `custodians` (a list of names), `last_refresh`, `next_refresh` and `released`. During intake, the next refresh date defaults to six months from issuance and can be adjusted per matter. The skill's sample row looks like this:

```yaml
  legal_hold:
    issued: true
    issued_date: 2026-02-15
    scope: "Sales org 2023–2026"
    custodians: ["Jane Smith", "R. Chen", "T. Patel"]
    last_refresh: 2026-02-15
    next_refresh: 2026-08-15
    released: null
```